Token counts priced at list rates, with the arithmetic done locally: that is how Claude Code arrives at the session cost it shows, unless a `modelPricing` table of the organization's contracted rates is in effect. The result appears in `/usage` on the `Estimated cost` line. As the label says, the number is only an estimate, so anyone who needs authoritative billing should not rely on it.